**datarobot-agent-assist**

`datarobot-agent-assist` is a skill in the DataRobot Agent Skills plugin from the Claude marketplace. It is meant for cases where the user wants to design, build, code, simulate, or deploy an AI agent to DataRobot. Its description draws an explicit boundary: the subject is an AI agent, "not a predictive model". The skill also applies when the user mentions certain terms, which include `agent_spec.md`, `dr-assist`, `datarobot-agent-assist`, dress rehearsal, and swarm.